**Moving a compaction workload to Google Cloud (Anthropic managed)**

*We prototyped on the Claude API with Claude Mythos Preview and threshold compaction. Production will use Claude Models on Google Cloud (Anthropic managed). Does everything carry over?*

The feature carries over, but your model isn't listed for it there. On Claude Models on Google Cloud (Anthropic managed), threshold compaction (automatic summarization of older context) is in beta for both the Messages API and Managed Agents, with:

- Claude Fable 5.2, 5.1 and 5
- Claude Mythos 5.2, 5.1 and 5
- Claude Opus 5.6, 5.5, 5, 4.8, 4.7 and 4.6
- Claude Sonnet 5.6, 5.5, 5 and 4.6
- Claude Haiku 5.5

Managed Agents also supports Claude Haiku 4.5. Since Claude Mythos Preview is missing, choose Claude Mythos 5.2, 5.1 or 5 to stay in that family.